**`pyright` and `ps` in the Bash tool**

`pyright` and `ps` both came under tighter Bash permission checks in Claude Code 2.1.290 (October 5, 2026). The Bash tool stopped treating `pyright` as a read-only command and began asking for permission before running it. For `ps`, the change was broader coverage: more forms of the command started asking for approval where they had previously run without asking.